**Q: How does the dcf-model skill get from operating profit to the cash flow it discounts?**

A: The dcf-model skill, part of the model-builder plugin in Anthropic's financial-services repository, has Claude build unlevered free cash flow in a fixed sequence:

```
EBIT
(-) Taxes (EBIT × Tax Rate)
= NOPAT (Net Operating Profit After Tax)
(+) D&A (non-cash expense, % of revenue)
(-) CapEx (% of revenue, typically 4-8%)
(-) Δ NWC (change in working capital)
= Unlevered Free Cash Flow
```

Taxes are computed on EBIT, and what remains is NOPAT. Depreciation and amortization (D&A) is added back because it is a non-cash expense, modeled as a percentage of revenue. Capital expenditure, also a percentage of revenue and typically 4-8%, is subtracted, as is the change in net working capital (NWC).